During code review, Lena notices that a colleague's hardware-store assistant rarely reads from cache even though the prompt looks the same each time. The commerce-prompt-caching skill in Anthropic's commerce-builder plugin names three building mistakes she should hunt for. The first is a set or dict iterated into prompt text or a schema without sorting. The second is `tools[]` membership decided per request, where a flag is read on each request instead of once at construction. The third is rebuilding the static text or the tool list inside the turn rather than in the constructor. Each breaks the cache hit. The reference agents in `anthropics/commerce-agents` avoid them: `ShoppingAgent.__init__` and `MerchantAgent.__init__` build the static text and `_tools` once per process, and `build_tools` emits built-ins in a fixed order with the `load_skill` enum sorted.